An HTTP 410 while paging through the legacy Claude Enterprise usage report means the cursor has expired, which can happen after a data refresh, and the client has to begin again at page one. In normal operation the client repeats its request with identical parameters, adding the previous response's cursor as `page`, for as long as `has_more` is true. The last page has `has_more` false and a null cursor. That opaque cursor is the `next_page` field of the Claude API's `GET /v1/organizations/analytics/usage_report`, called with a `read:analytics` key.